Whenever a neighborhood report in a home-buying app comes back incomplete, the code discards the response and submits the buyer's original question again from scratch. The reports rely on the Claude API's `web_search` and `web_fetch` tools, which Anthropic runs on its own servers.

Those incomplete responses have `stop_reason: "pause_turn"`. It appears when the server-side tool loop reaches its iteration limit while Claude is still working, and it has a specific continuation pattern:

1. Keep the paused response instead of dropping it.
2. Add it to the conversation after the buyer's question.
3. Send that whole conversation in a new request.

With the paused response present, Claude continues where it left off. The app doesn't construct `tool_result` blocks for these server tools; its part is to re-send the conversation and check the `stop_reason` of the response that follows.